The output template of the `policy-diff` skill (regulatory-legal plugin, Anthropic's claude-for-legal repository) closes with a warning headed "Verify citations before relying on them." It says the regulatory citations and policy references were AI-generated and have not been checked against a primary source, and that such citations are sometimes fabricated, misquoted or stale. Before acting, the reader is told to confirm accuracy, effective date and current status against Westlaw, the firm's research platform or the issuing authority's website. Citations whose tag includes `verify`, such as `[web search — verify]`, carry higher fabrication risk and should be checked first.